A platform lead at a games studio distributes a mandatory add-on whose automated steps the whole team depends on. The studio plans to switch add-ons off for a week, and he assumes the mandatory one will keep running because the studio requires it.

That assumption is wrong. In a Claude Team or Enterprise organization, those automated steps are the plugin's hooks, and **Required** is one of the availability settings an Owner can give a plugin. When the organization turns plugins and skills off under **Policy** in **Organization settings** and a plugin stops loading as a result, its hooks stop running too. A plugin set to **Required** gets no exception.

He should plan the week without those hooks. Claude Desktop may also remove the required plugin's saved copy from members' computers, and changes members made to it don't return when it downloads again.